**Dimming the lights from a hosted agent**

A concert venue's assistant can change stage lighting by calling a function that talks to the venue's own control desk. In the current Messages API loop, the code walks through `tool_use` blocks, calls that function and sends back a `tool_result` message. The developer wonders how a hosted agent could reach equipment in the building.

Claude Managed Agents (beta) handles this with custom tools, which are the only tools the client executes; built-in tools run in the session sandbox on their own. The steps are:

1. Declare the lighting function on the agent as `{"type": "custom", ...}`, described with JSON Schema.
2. Read the session's event stream.
3. When an `agent.custom_tool_use` event arrives, run the function in the venue's code.
4. Reply with a `user.custom_tool_result` event.

The function keeps running in the venue's own client, but an event now triggers it, with no request loop around it.